A maintainer inherits a real-estate company's video tour service and spots a line claiming each token was issued two hours ago. It looks like a bug, and she is tempted to set it to the current time.

The line is deliberate. Zoom requires that a Video SDK JWT (JSON Web Token) satisfy `exp - iat >= 2 hours`, where `iat` is the issued-at timestamp and `exp` the expiration timestamp. The authorization reference in the partner-built Zoom plugin for Claude recommends tokens that expire 10 seconds after generation, so it backdates `iat` by 7200 seconds to keep the gap wide enough:

```javascript
const iat = Math.floor(Date.now() / 1000) - 7200; // 2 hours ago
const exp = Math.floor(Date.now() / 1000) + 10;   // 10 seconds from now
```

With `iat` at the current time, the gap would be 10 seconds and would break the rule.